After a fleet-maintenance startup switched its parts-lookup tool from always needing sign-off to letting the server decide, some sessions began to hang. The client showed a prompt only when its config file listed the tool as `always_ask`.

That check looks in the wrong place. In Claude Managed Agents, a tool with `permission_policy: { type: 'auto' }` still evaluates to `ask` when the server reaches no determination, and the call then waits for a `user.tool_confirmation` that this client never sent. The fix is to gate on the event rather than on the configured policy. In TypeScript:

```ts
if (
  (event.type === 'agent.tool_use' || event.type === 'agent.mcp_tool_use' || event.type === 'agent.custom_tool_use') &&
  event.evaluated_permission === 'ask'
) {
  // prompt, then send user.tool_confirmation
}
```

One test on `evaluated_permission` covers `always_ask` tools and undetermined `auto` calls alike.